The widest choice of models for running tool calls from Claude-written code belongs to the Claude API. Its Messages API supports seven Opus versions (Claude Opus 4.5, 4.6, 4.7, 4.8, 5, 5.5, 5.6), four Sonnet versions (Claude Sonnet 4.6, 5, 5.5, 5.6), three Fable versions (Claude Fable 5, 5.1, 5.2), four Mythos models (Claude Mythos 5, 5.1, 5.2, and Mythos Preview), and Claude Haiku 5.5. These are the models with programmatic tool calling, which depends on code execution tool version `code_execution_20260120` or newer.